**My understanding is that Cyera rolled Claude out to the whole company partly because employees outside engineering were already asking for it. Do I have that right?**

You do. Steve Klementowski, Cyera's VP of AI, said Claude Code had started to leak into non-R&D teams, who saw its promise and asked for it. He gave other reasons too. Cyera wanted a general-purpose agentic tool so that people could solve their own workflows, and its technical teams were already heavy Claude users, so expanding that tool company-wide made the most sense. Klementowski added that some other tools existed, but there was not much for business users.